**Claude Code printed `to use your /ship, turn ship-local off in skillOverrides`. What does it want from me?**

The message tells you that your custom skill or command didn't load, because its name is one that Claude Code's built-in `/ship` and `/steward` commands reserve. Any other line that starts `to use your /ship` or `to use your /steward` means the same thing. You have two fixes. You can keep your command's name and turn off the built-in command; for `/ship` alone, that means setting `"ship-local": "off"` under `skillOverrides` in a settings file (Claude Code v2.1.333 or later), removing any `skillOverrides` entry that turns off your own command, and restarting. Or you can rename your skill or command and restart Claude Code.